**Speed-to-lead has no auto-send mode**

The speed-to-lead skill in Anthropic's Small Business plugin drafts replies to leads but has no auto-send mode. An owner saying "just send them from now on" does not create one. The skill's gotchas file acknowledges that an owner who has approved thirty drafts unedited will reasonably ask Claude to stop asking. It holds the rule anyway, reasoning that a reply in the owner's name is still the owner's decision, and that the one time a draft is wrong is the one time they needed to see it.